Assembled Assist, the AI agent and copilot from the support operations company Assembled, uses Claude for several support tasks listed in Anthropic's case study. It performs dynamic ticket categorization, using meta-prompting that adapts to each customer's unique taxonomy, meaning that customer's own set of categories. It routes cases between AI and human agents based on case complexity and customer sentiment. It also generates and enhances responses in real time.